**How bad is it really if a Claude API federation rule for Google tokens ends its `subject_prefix` with `*`? It only trusts Google's issuer, after all.**

It's a serious hole. With Workload Identity Federation, the federation rule decides which Google-signed identity tokens can be exchanged for Claude API access, and trusting the issuer `https://accounts.google.com` doesn't confine it to your own accounts. Google's `sub` claim is an opaque number with no stable prefix, so a `subject_prefix` with a trailing `*` matches arbitrary service accounts across every Google Cloud project, not just yours. Any of those accounts could obtain a federated Anthropic token. Remove the prefix match and put the service account's full numeric unique ID in `claims.sub`; `subject_prefix` should never be used with Google tokens.